No trades are placed and nothing is sold inside Claude when a user backtests a strategy with this marketplace plugin, because its listing limits it to research and education. The backtest runs are still billed, and they draw on the plan and credits of the account the user holds with the service. Both the plugin and that account go by the name TextToQuant.